**The `details` object in Claude API Invites errors**

The `details` object accompanies each error of the Claude API's organization Invites resource and repeats the error's `error_code`. It has a separate type for each of the four errors: `AlreadyMemberErrorDetails`, `CannotInviteEmailsWithUnverifiedDomainsErrorDetails`, `EmailDomainNotAllowedErrorDetails` and `InviteAlreadyExistsErrorDetails`. The `already_member` error, for example, has this shape:

```
error_code: "already_member"
  details: AlreadyMemberErrorDetails
    error_code: "already_member"
```